Pasting rows of survey answers into a chat message worked for a city parks department's prototype. The real export is a file named `data.csv` on the server's disk, and the developer wants the agent to work with the file itself.

For a Claude Managed Agents (beta) session, the file is uploaded first. The Anthropic Go SDK does this with `client.Beta.Files.Upload`, whose `File` parameter takes an opened file, such as the value that `os.Open` returns. The response's `file.ID` identifies the upload.

```go
csvFile, err := os.Open("data.csv")
if err != nil {
    panic(err)
}
defer csvFile.Close()

file, err := client.Beta.Files.Upload(ctx, anthropic.BetaFileUploadParams{
    File: csvFile,
})
if err != nil {
    panic(err)
}
fmt.Printf("File ID: %s\n", file.ID)
```

Mounting is a separate step: the ID is passed as `FileID` in a session's file resource.